A tabletop role-playing narrator stores its world lore for an hour and the current scene for five minutes. The developer sees one total for newly stored tokens in each Claude API response and tries to estimate the split by counting characters.

No estimate is needed. With prompt caching, the response's `usage` includes a `cache_creation` object that divides cache writes by lifetime:

```json
{
  "usage": {
    "input_tokens": 2048,
    "cache_read_input_tokens": 1800,
    "cache_creation_input_tokens": 248,
    "output_tokens": 503,
    "cache_creation": {
      "ephemeral_5m_input_tokens": 148,
      "ephemeral_1h_input_tokens": 100
    }
  }
}
```

`ephemeral_5m_input_tokens` counts tokens written with the 5-minute lifetime, and `ephemeral_1h_input_tokens` counts those written with the 1-hour lifetime. `cache_creation_input_tokens` equals their sum: 148 + 100 = 248. The developer can log the two inner values to see the split, but should not add them to the total, which would count the same writes twice.